`name` and `model` are the two required fields on an agent object in Claude Managed Agents. The first is a human-readable string, and the second identifies the Claude model. Seven further fields may be supplied or omitted: `system`, `tools`, `mcp_servers`, `skills`, `description`, `multiagent` and `metadata`. The smallest valid agent definition contains only the required pair:

```json
{"name": "Report writer", "model": "claude-opus-5-6"}
```